Requests to Claude on Amazon Bedrock (`bedrock-runtime`) can go unattributed to end customers because of the installed SDK version. Anyone who ran the documented commands for installing a Bedrock SDK might have an earlier release, which leaves attribution off unless the developer writes the user profile ID into the body. Keep that edit narrow: the request URL is assembled from the body's `model` value and, when streaming, from `stream: true`, so the rest stays untouched. The one field to add is `user_profile_id`.